# Document blocks and image blocks compared

The `anthropic_beta_deployment` data source in the public beta Anthropic Terraform provider reports a deployment's initial user message under `initial_events.user_message.content`. A deployment is a configured instance of an agent, and initial events are sent to each of its sessions immediately after creation. Two of the content block attributes, `document` and `image`, have a nested `source` that describes where the data comes from. Their schemas overlap but are not the same.

| | `document` | `image` |
|---|---|---|
| Block attributes | `context`, `source`, `title` | `source` only |
| `base64` under `source` | Yes | Yes |
| `file` under `source` | Yes | Yes |
| `text` under `source` | Yes | No |
| `url` under `source` | Yes | Yes |

At the block level, a document has three read-only attributes. The string `context` gives the model additional context about the document, `source` is the source of the document data, and `title` is the title of the document. An image block has a single attribute, `source`, with no title or context beside it.

One level down, `document.source` lists four attributes and `image.source` lists three. The missing one for images is `text`.

The four document attributes hold these values:

- `base64` has `data`, the base64-encoded document data, and `media_type`, the MIME type of the document, for example "application/pdf".
- `file` has `file_id`, the ID of a previously uploaded file.
- `text` has `data`, the plain text content.
- `url` has `url`, the URL of the document to fetch.

The name `data` appears twice with different meanings. It is encoded content under `base64` and plain text under `text`.